# A rollout timeline for Renewal Watcher

Renewal Watcher is the Claude Managed Agent template in anthropics/claude-for-legal that reports on contract renewal and cancel-by deadlines. Several of its setup tasks come with a stated point by which they must be done.

**At deployment.** Export the API key and connector URLs, then run the deploy script:

```bash
export ANTHROPIC_API_KEY=sk-ant-...
export IRONCLAD_MCP_URL=...
export GDRIVE_MCP_URL=...
../../scripts/deploy-managed-agent.sh renewal-watcher
```

`IMANAGE_MCP_URL` and `DOCUSIGN_MCP_URL` are optional additions. If signed agreements live in iManage or DocuSign, the matching connector has to be enabled in the manifest.

**Before trusting the output.** Check the lookahead windows. The `deadline-calculator` worker defaults to tiers of overdue / 30 / 60 / 90 / 180 days. SaaS order forms under one year, or multi-year enterprise MSAs (master services agreements) with 12-month notice windows, call for new thresholds in both the deadline-calculator prompt and the matching sections of `alert-writer.yaml`.

**Before turning on the work-product header.** The headless append in `agent.yaml` instructs the agent to prepend the playbook's work-product header. Verify its language with the team's GC (general counsel) first.

**Before enabling scheduled runs.** Confirm that the playbook's escalation matrix matches current approval authority, including who signs off on letting an auto-renewal lapse and who signs off on a renegotiation above a dollar threshold. The `deadline-calculator` uses that matrix to decide whether to set `escalation_needed: true` and whom to route to. The `alert-writer` worker has the `escalation-flagger` skill loaded for formatting.

**Before the first scheduled run.** Set the playbook configuration's **House style → Renewal alerts** field, or the handoff will dead-letter. The agent sends no Slack messages itself. The orchestrator reads the channel from that field and passes `alert-writer`'s `handoff_request` to a Slack send worker.